When a user explicitly asks to send feedback about Verity, their words can go to the Verity team verbatim. An explicit request is the only case in which this is meant to happen. The component responsible is `feedback`, part of Verity by Codacy, a plugin for coding agents that is listed in the Claude marketplace.